**Which platforms are Messages-API-only for Claude's languages?**

*I consult for clients on different clouds and keep having to look this up. When a client wants Claude working in Arabic or Bengali, on which platforms should I rule out Managed Agents from the start?*

Four platforms list the Messages API as the sole API for Claude's multilingual support:

1. Amazon Bedrock
2. Amazon Bedrock (bedrock-runtime)
3. Claude Models on Google Cloud (Google managed)
4. Microsoft Foundry

On these four, design the Arabic or Bengali feature around the Messages API, where multilingual support is Available for all models. The restriction concerns the API and leaves model choice open. Watch the Google Cloud name: only the Google managed offering belongs to this group, while the Anthropic managed offering lists Managed Agents too.